**Every local session request to the Compliance API now 404s, even the list. Should I purge my queue of session IDs?**

Keep them if the message is this one:

```text
Local sessions are not available.
```

Local sessions are the ones that run on users' machines, as opposed to remote sessions in the cloud. All local session calls, the list among them, return this 404 for as long as those endpoints are unavailable to your parent organization. The response has nothing to do with the session ID you sent, and the condition can be temporary. It differs from the ordinary 404 that names a resource, which usually means that the resource was deleted or never existed and can be dropped from a queue.